# Design note: sizing `SKILL.md` for Claude Code

**Decision.** Each of our Claude Code skills keeps its `SKILL.md` under 500 lines, the recommended size, and moves detailed reference material into separate files in the skill's directory.

**Cost at load time.** A regular session holds skill descriptions so Claude knows what is available, and the full content of a skill loads only upon invocation. A subagent with preloaded skills doesn't wait for invocation, since the full skill content is injected when it starts. A long `SKILL.md` therefore occupies such a subagent's context from the beginning.

**Cost of the other files.** Reference files such as `reference.md` and `examples.md` enter context only when needed. A utility script such as `scripts/helper.py` is executed, not loaded. Text placed in these files isn't pulled in on every run of the skill.

**Behavior under auto-compaction.** Auto-compaction is the summarizing of a conversation to free context, and it carries invoked skills forward within limits:

- Claude Code re-attaches the most recent invocation of each skill after the summary.
- Only the first 5,000 tokens of each skill are kept.
- All re-attached skills share 25,000 tokens.
- The budget fills from the most recently invoked skill backward, so a session that invoked many skills can lose older ones completely.

**Consequences for authors.** Because compaction keeps the beginning of a skill, we put the most important instructions at the top of `SKILL.md`. Five skills that each use the full 5,000 tokens exhaust the combined budget, while shorter skills leave room for more of them to be re-attached.